**`result = {"event_id": "evt_123", "status": "created"}` in Ring 1**

`result` is the Python dict that stands in for tool execution in Ring 1, the single-call program of Anthropic's Claude API tutorial "Build a tool-using agent". It is hardcoded so that the example stays self-contained; a real system would call its calendar API at this step.

```python
result = {"event_id": "evt_123", "status": "created"}
```

Once the dict has been sent back in a `tool_result` block, the expected reply from `claude-opus-5-6` is "I've scheduled your 30-minute sync with Alice and Bob for Monday, March 30 at 10am."